# Workflow review: "Let Claude for Outlook run my client inbox"

**Proposal.** An associate wants the Claude for Outlook add-in to decide which client emails matter, write replies, and send them overnight. To avoid interruptions, the associate plans to select "Always allow" on every connector's approval card.

**Comment 1: the add-in cannot send, and unattended sending is not recommended.** Every draft it produces lands unsent for review, whether mail or invite. The overnight step has no support in the add-in's own access.

**Comment 2: "Always allow" removes a safeguard.** Connectors are separate from the add-in's access, and some of them can send. Once "Always allow" is selected for one of those, Claude can send through it without asking. The exception is actions that ask every time, such as sending mail through the Microsoft 365 connector.

**Comment 3: client email is untrusted input.** Bodies, signatures, and attachments can hide instructions aimed at Claude, a technique called prompt injection. Hidden text might tell Claude to forward a thread or draft a reply that nobody requested, and Claude may treat it as a legitimate request. Each draft and inbox action should be reviewed before it is accepted, especially for external or untrusted senders.

**Comment 4: two uses in the proposal are not recommended.** One is client-facing or counterparty correspondence sent without reading the draft first. The other is replacing your own judgment on which emails matter or how to handle a relationship. A third caution applies wherever a mailbox holds privileged or regulated data without appropriate organizational controls.

**Revised workflow.** Claude triages and drafts, connector approvals stay on, and the associate reads each draft and selects Send.